The `compaction` block can serve as the new start of a client's message list. Under threshold compaction on the Claude Messages API (beta `compact-2026-01-12`, edit `compact_20260112`), this block holds the summary of older context, and a client may drop the compacted messages and send only the block and whatever follows it. Two exceptions apply. With async tools, trimming is not always safe, because a tool call can still be running at the block. When the block's `content` is `null`, nothing was compacted, and the original messages must stay.